**Why a peek reply doesn't interrupt a busy session**

Replying to a Claude Code background session mid-response, through the peek panel of the research-preview agent view, normally leaves the response running: your message goes into the session's message queue. Most commands are held until the turn finishes, including ones that would execute instantly if typed at the session's own prompt. Apart from an exact `/stop`, which halts the session, four commands skip the wait and execute immediately: `/model`, `/effort`, `/rename`, and `/usage`. Shell jobs behave differently, taking every reply as typed terminal input.